Bumping a version number seemed like a one-character change to the developer of a bedtime-story app, who planned to edit the model string from Fable 5.1 to Fable 5.2 and leave the client alone. That edit doesn't fit the endpoint the app uses. The `bedrock-mantle` endpoint, where Claude in Amazon Bedrock serves the Messages API, offers two Fable models, both open access: Claude Fable 5.1 (`anthropic.claude-fable-5-1`) and Claude Fable 5 (`anthropic.claude-fable-5`). Amazon Bedrock serves Claude Fable 5.2 only on its other endpoint, `bedrock-runtime`, which carries the `InvokeModel` and `Converse` APIs. The developer can keep the app on `bedrock-mantle` with Fable 5.1 or Fable 5, or call `bedrock-runtime` to use Fable 5.2.